A payroll company's remote tool server has three access problems on Vusi Costa's list. Human users should log in, a nightly batch service should connect with no person involved, and the tool that changes records should demand more permission than the ones that only read.

The MCP TypeScript SDK repository (modelcontextprotocol/typescript-sdk) has one authorization example per problem, each a runnable server and client pair in `examples/`. For user login, `oauth` adds OAuth with the authorization code flow. For the batch service, `oauth-client-credentials` accepts machine-to-machine OAuth using client credentials. For uneven permissions, `scoped-tools` requires different scopes (named permissions carried by a token) for different tools.

Vusi finds them at paths such as `https://github.com/modelcontextprotocol/typescript-sdk/tree/main/examples/scoped-tools`. The Node/TypeScript SDK v2 guide in Anthropic's mcp-builder skill lists all three among its further features.